**Ten Claude models, one beta header**

Grouped by family, the models that take part in credited retries after a refusal are these:

- Fable: `claude-fable-5-2`, `claude-fable-5-1`, `claude-fable-5`
- Mythos: `claude-mythos-5-2`, `claude-mythos-5-1`
- Opus: `claude-opus-5-6`, `claude-opus-5-5`, `claude-opus-5`
- Sonnet: `claude-sonnet-5-6`, `claude-sonnet-5-5`

The Claude Platform feature that they support is called fallback credit. It is still in beta, and a developer enables it by sending `fallback-credit-2026-07-01` as a beta header.